**I heard TurboTax customers rated the Claude-powered explanations as more helpful than what came before. True?**

Yes. After Intuit began powering TurboTax's federal tax explanations with Claude, it saw customer ratings on helpfulness increase compared to previous experiences that weren't powered by Claude. Anthropic's case study on Intuit reports the direction of the change without giving a percentage or score. The explanations being rated are the simple accounts of tax calculations that filers get during federal tax reviews through Intuit Assist for TurboTax, Intuit's AI financial assistant.